A freelancer wiring a chat widget for a bookshop cannot tell when to stop calling the model and show the shopper an answer. Her current workaround is to always make exactly two calls.

The Claude API reports this through the stop reason. The `chatbot_interaction` function in the Claude Cookbook customer service agent recipe (Python, published April 3, 2024, model set to `claude-opus-5-5` in the code) loops while `response.stop_reason == "tool_use"`, meaning Claude is requesting a tool, and afterwards extracts the text:

```python
final_response = next(
    (block.text for block in response.content if hasattr(block, "text")),
    None,
)
print(f"\nFinal Response: {final_response}")
return final_response
```

In the sample output, once the `cancel_order` result was sent back, the next response had the stop reason `end_turn` and a single text block confirming that order O1 was cancelled. The loop ended there, and the function printed and returned that text.